On Monday morning, a security analyst named Olu finds that his organization's continuous code scanning in Claude is switched off. Nobody on his team touched it. The only recent change came from an administrator, who on Friday moved the organization to encryption keys that the company manages itself.

That change explains the symptom. Olu's tool is Claude Security, the vulnerability scanning capability in beta for Claude Enterprise plans, and it does not work with customer-managed encryption keys (CMEK). Turning on CMEK turns off Claude Security for the organization, so the effect reaches beyond Olu's own projects.

Since the two cannot be used together, Olu and the administrator have to settle which one the organization keeps. Any Enterprise administrator who is considering CMEK should check first whether teams rely on Claude Security for scanning.